Listing someone's Zoom cloud recordings over MCP starts with a `userId`, the single required value, and with user OAuth the value `me` is commonly accepted. Results can be narrowed by date with `from` and `to`, by integer meeting number with `meeting_id`, or with the flag `mc`. The boolean `trash` includes trashed recordings, and `trash_type` picks a trash category. Paging uses `next_page_token` and `page_size`, which defaults to 30 and tops out at 300. Per the Zoom plugin's tool reference, the scope is `cloud_recording:read:list_user_recordings` and the tool is `recordings_list`.